**Async tools and the lifetime of a message thread**

Message threads (beta, header `message-threads-2026-08-12`) let the Claude Messages API hold a conversation on the server, so that later requests send only new messages. The first request carries `"thread": {"type": "create"}`, and later ones carry `"thread": {"type": "continue", "previous_message_id": ...}`. A thread is short-lived: it expires 5 minutes after its last request.

Async tools fit awkwardly with that lifetime. An async tool call can keep running while the conversation goes on, and its outcome is delivered afterwards as a *late result*. When a call runs for minutes, the thread may be gone by the time it finishes. The request that delivers the late result then fails with a 404 error, and the application has to replay, which means sending the whole conversation again from its own copy.

Expiry is not the only source of that error. A continue request that sends a result can return a 404 with the code `thread_not_found` even when the thread was used moments earlier. Some threads accept no late results at all, and nothing announces this except the 404 itself. Code should therefore be ready for the error every time it sends a late result.

Recovery is a new create request that contains the full conversation and the result. Any result that a request without `thread` accepts is also accepted on a create request.

When most of a conversation's late results would arrive after the thread has expired, omit the `thread` field and send the conversation in full on each request.